A real estate brokerage already runs servers for its listings, and it wants the new description writer in its agents' iPad app to reach Claude through them.

Claude for Foundation Models, the beta Swift package for Apple's OS 27 betas, has an `auth:` value for this: `.proxied`. The other two are `.appAttest`, for shipping without a back end, and `.apiKey`, for development only.

```swift
ClaudeLanguageModel(
  name: .sonnet5,
  auth: .proxied(headers: ["X-App-Token": "..."]),
  baseURL: URL(string: "https://api.example.com/claude")!
)
```

The relay at `baseURL` adds the Claude API credential server-side, so the app ships no key. The `headers` are sent on every request so the relay can authorize the caller, and `[:]` works if it needs none. The relay receives standard Messages API requests, attaches a Workload Identity Federation access token or a Developer API key as `Authorization: Bearer <credential>`, and forwards them to `https://api.anthropic.com`.